A 400 error from a Claude Opus 5 request that uses effort `xhigh` or `max` can come from an attempt to switch thinking off in the same request. Claude Opus 5 thinks by default, and turning that off is allowed only at effort `high` or lower. There are two ways to resolve the conflict: drop the effort to `high` or below, or keep the higher effort and let thinking stay on. The setting that conflicts with `xhigh` and `max` is `thinking: {"type": "disabled"}`.